**Crawl speed on the same domain**

How fast a crawler works through the same domains is something Anthropic takes care over when its robots, such as ClaudeBot, access the web. Where appropriate, Anthropic also respects Crawl-delay, the non-standard robots.txt extension that site owners can use to limit crawling. Both practices serve the goal of minimal disruption, and they put into effect one of Anthropic's data collection principles: its crawling should be neither intrusive nor disruptive.